The setting named **Enable Claude Tag in Slack** is the organization-wide default for whether Claude is on in Slack. An organization owner changes it in claude.ai, on the **Slack** page of Claude Tag settings at https://claude.ai/admin-settings/claude-tag/channels/slack. If Claude Tag read-only mode is on, the owner turns that mode off before turning off the default. Switching this default off is part of a procedure that turns Claude off in channels that are in use, so approved channels should have Claude turned on first.